Tomás, a commercial counsel, needs to know whether a limitation clause is enforceable. His firm's research tool turns up almost nothing, and he worries that an AI assistant will quietly supply an answer from memory.

The vendor-agreement-review skill in Anthropic's claude-for-legal repository addresses this with a rule named "No silent supplement." It applies when a query to the configured legal research tool returns few or no results for a rule the memo needs, such as enforceability of a limitation clause, indemnity scope, or governing-law choice. The skill instructs Claude to report what was found and stop. Claude is told not to fill the gap from web search or model knowledge without asking.

The reason is who holds the decision: "A lawyer decides whether to accept lower-confidence sources." Claude is to tell Tomás that coverage appears thin and ask how he wants to proceed.